At a university library, Claude Enterprise reaches the catalog server through an MCP tunnel with two installs. The engineer auditing it prints each install's certificate authority (CA) fingerprint. One install returns nothing. The other returns a value that the Owner can't locate on the tunnel's page. Both installs have carried traffic before.

The tunnel check covers both symptoms with one rule. If an install has ever connected to this tunnel, and it prints either nothing or a fingerprint that an Owner doesn't find under **Certificates**, add the old fingerprint from your records to the list of expected CAs. The reason is that the proxy can be using an old CA that the command doesn't print. The Owner's help is needed here, since the test depends on what appears under **Certificates**. With the old fingerprints added, the Owner compares the finished list with the page and checks each token.